Specification level is one of the things to review in each prompt of a Claude eval, and it can be wrong in either direction. An under-specified prompt leaves a required output, filename or format unstated. An over-specified prompt is a step-by-step recipe that leaves the model nothing to decide. Wording is a related concern: if a case seems hard only because it is phrased obscurely, its score measures prompt-deciphering. State the problem plainly and let the problem itself be hard.